After swapping the model name in a veterinary clinic's appointment-intake bot to `claude-fable-5-2`, a developer sees every Messages API call come back as a 400 error. The rest of the request is old code that nobody reviewed.

Claude Fable 5.2 and Claude Mythos 5.2 (`claude-mythos-5-2`) reject several request patterns with a 400 error, so she checks for each one:

- `thinking: {type: "disabled"}`, since adaptive thinking is always on
- manual extended thinking, written as `thinking: {type: "enabled", budget_tokens: N}`
- a prefilled assistant message, meaning text that the app supplies as the start of Claude's reply
- a forced tool choice, either `{type: "any"}` or `{type: "tool", name: "..."}`

Sampling parameters are the last suspect. Certain values of `temperature`, `top_p`, and `top_k` also produce a 400 error on both models, so all three should be omitted from the request.